# Troubleshooting: Sealed Safety Data in an S3 bucket looks older than 28 days

**Applies to:** Enterprise Frontier Safeguards (EFS, beta) on Claude Platform, with an Amazon S3 bucket as customer-owned storage.

**Symptom:** While inspecting your bucket, you find Sealed Safety Data that seems to have outlived its time. Sealed Safety Data means the prompts, responses, and model reasoning that Anthropic writes in its own encrypted format, which your team can't read.

**Background:** This data is meant to stay in your bucket only for a limited number of days after you send the request. That window is the retention period, and on Claude Platform it runs up to 28 days.

**Explanation 1: part of the object is still within the period.** Anthropic deletes whole objects, and it does so once everything in an object is past the retention period. As long as any content in the object hasn't reached that point, the condition for deletion isn't met.

**Explanation 2: it is an old version or another object that stays longer.** On Claude Platform with Amazon S3, old versions and some objects remain in the bucket beyond the usual deletion. Finding one does not by itself show that deletion has failed.

**Is a cleanup job missing?** No. In this setup Anthropic performs the deletion, and you aren't expected to configure any cleanup for it.

**What to check first:** Determine whether the item you found is an old version or a current object, and confirm that it is Sealed Safety Data and not a Transcript, which is a separate, readable category of EFS data.